**Reading `caller` before sending a running result**

`caller` is a field on a `tool_use` block in the Claude Messages API. Under programmatic tool calling, a `caller` that names code execution marks the call as one made by code that Claude wrote. Async tools don't cover these calls, so a `tool_result` with `status: "running"` isn't an option for them. The application replies with a final result, as in this JSON block:

```json
{ "type": "tool_result", "tool_use_id": "toolu_03", "content": "Lint finished: 0 errors" }
```